**Enabling Anthropic models in an AWS account**

An AWS account that has never invoked an Anthropic model on Amazon Bedrock needs a one-time step before Claude Code can call one. A person holding the right IAM permissions opens the **Model catalog** in the Amazon Bedrock console, picks an Anthropic model, and fills in the details requested. There is no waiting period, because access arrives as soon as the details are sent. This step is the submission of use case details, and each AWS account does it a single time.